The groups labeled "Claude Opus 5.5" and "Claude Opus 4.x" appear as two separate entries in Anthropic's example response from `/v1/organizations/rate_limits`, the organization endpoint of the Claude Rate Limits API. Each entry is its own rate limit group with its own `limits` list, and in this sample both lists hold the same numbers. They are illustrative values from one response, so an organization should read its actual limits from the endpoint.

```json
"limits": [
  { "type": "requests_per_minute", "value": 4000 },
  { "type": "input_tokens_per_minute", "value": 10000000 },
  { "type": "output_tokens_per_minute", "value": 800000 }
]
```